`settings.reply_mode` on `anthropic_beta_claude_tag_slack_channel`, the Anthropic Terraform provider's resource for a Slack channel set up for Claude Tag, sets how Claude takes part in the channel. Its four nested options are `automatic`, `mention_only`, `always_awake` and `thread`. Only a channel takes a reply mode. An update of a workspace that sends a value for it is refused, and a workspace update that sends null changes nothing.